**How to list what can drift from your Claude Tag API configuration**

Teams that manage Claude's Slack setup through the Claude Tag API (beta, Claude Enterprise organizations only) often turn on read-only mode, which blocks many manual changes in claude.ai and Slack. Some changes remain open, and when a person makes one after your API call, the person's value stands because the later change wins. Work through these steps to find where that can happen.

1. **Check whether the mode is on.** With it off, people can replace any setting and any Bundle attachment, so everything is a candidate for drift.
2. **Flag `reply_mode` everywhere.** Manual changes to the reply mode are allowed under the mode.
3. **Flag `instructions` and `model` on group direct messages.** Edits to these two are refused except when someone makes them in Slack on a group direct message.
4. **Flag `environment_id` if you have a self-hosted runner pool.** The environment is locked, but a person may change it to start or stop using such a pool.
5. **Expect channels you didn't create.** The API's list of channels can grow when someone uses Claude in a channel for the first time, saves an allowed setting there, or adds Claude to it in Slack (unless Claude is off there).
6. **Look at channel rules.** A channel rule applies a Bundle, a set of things like instructions, repositories and credentials, in many channels at once. Read-only mode doesn't cover these rules, so a person can use one to give Claude a Bundle's access in a channel.
7. **Note the settings outside the API.** An organization owner, and anyone else who can save such a setting on a channel, may still change a Claude Tag setting that the API doesn't manage.